Claude may switch to a different approach partway through a Claude API response, or explain to the user that a search couldn't be completed, without your code having reported any problem. That is what happens in most cases, though not all, after an internally run tool fails. A network issue during web search is a typical trigger: the API records the error in the tool's result block, and Claude continues from there. This pattern describes server tool errors, as opposed to errors in client tools that your application runs.